Working on a report template, a graphic design student needs a short list of cool-toned colors with exact values, so that every page uses the same shades. The Arctic Frost theme, part of the theme-factory skill in Anthropic's anthropics/skills GitHub repository, supplies a palette of four colors, each given as a hex code (a six-digit value that identifies a color exactly):

```
Ice Blue     #d4e4f7
Steel Blue   #4a6fa5
Silver       #c0c0c0
Crisp White  #fafafa
```

The set holds two blues, one silver and one white, in keeping with a theme described as cool, crisp and winter-inspired. To follow Arctic Frost, the student enters `#d4e4f7`, `#4a6fa5`, `#c0c0c0` and `#fafafa` as the template's colors. The palette has no fifth color.